**Q: My script printed an update called `claude_meetings_trusted_guests_enabled` from the Claude compliance activity feed, and I honestly have no idea what a "trusted guest" is. Can someone explain?**

In Claude Meetings, trusted guests are people from outside the organization whom a member trusts. The update you saw means that the setting that allows trusted guests was changed.

The Claude Compliance API returns it from `GET /v1/compliance/activities`, inside the `updates` array of a `ClaudeOrganizationSettingsUpdated` activity. Compare `previous_value` with `current_value` to see the direction of the change. Both are optional, and each is a boolean or null.

```json
{
  "type": "claude_meetings_trusted_guests_enabled",
  "previous_value": false,
  "current_value": true
}
```

In this example, the setting went from `false` to `true`.